**I've been digging through the Zoom Virtual Agent iOS sample looking for the one spot that decides how URLs get handled, and I can't seem to find a single place. Am I missing something?**

There isn't a single place to find. The Virtual Agent iOS reference map in the partner-built Zoom plugin for Claude, in Anthropic's knowledge-work-plugins GitHub repository, observes that URL routing policy in the Zoom Virtual Agent iOS samples is divided between two mechanisms. One is delegate interception, and the other is message-handler command processing. To understand the whole routing policy, read both the delegate code that intercepts URLs and the code that processes commands arriving at the message handlers. The map gives this as an observed pattern in the samples.